**Q: Any way to install Claude Code on Windows without going through curl's revocation check at all?**

Two options. The first is the PowerShell installer, run from a PowerShell window:

```powershell
irm https://claude.ai/install.ps1 | iex
```

It downloads through .NET instead of curl, and an unreachable certificate revocation server doesn't make it fail. The second option is winget, which leaves curl out of the install altogether:

```powershell
winget install Anthropic.ClaudeCode
```

Either route helps when curl stops with `CRYPT_E_NO_REVOCATION_CHECK (0x80092012)` or `CRYPT_E_REVOCATION_OFFLINE (0x80092013)`. Those errors mean curl got through to the server but your network blocked the revocation lookup, a frequent situation behind corporate firewalls.